The Hardware Buddy BLE bridge, which links Claude for macOS or Windows to devices over Bluetooth LE, is off by default. Turning it on takes three steps. First, choose Help → Troubleshooting → Enable Developer Mode, which adds a Developer menu to the menu bar. Next, choose Developer → Open Hardware Buddy…, which opens the pairing window. Finally, click Connect and pick the device from the scan list. On first use the operating system prompts for Bluetooth permission.